**Reference card: SDK names for automatic resuming**

Resumable Messages (beta) lets a long Claude response pause and complete in later requests, each carrying a resumption token. The Anthropic SDKs can send those later requests for you. Two names matter in each language: the helper that you pass when creating the client, and the beta messages interface that your requests must go through.

| Language | Helper passed at client creation | Beta messages interface |
|---|---|---|
| Python | `BetaAutoResumeMiddleware` | `client.beta.messages` |
| TypeScript | `betaAutoResumeMiddleware()` | `client.beta.messages` |
| C# | `BetaAutoResumeHandler` | `client.Beta.Messages` |
| Go | `betaresumption.WithResumes()` | `client.Beta.Messages` |
| Java | `BetaAutoResumeInterceptor` | `client.beta().messages()` |
| Rust | `beta_max_resumes()` | `client.beta().messages()` |

In PHP, the beta messages interface is written `$client->beta->messages`.

**You supply** a limit on how many resuming requests a single turn may use. In Python that is `max_resumes`, as in `BetaAutoResumeMiddleware(max_resumes=3)`.

**The SDK supplies** the opt-in. For requests through the beta messages interface it enables Resumable Messages and sends the beta header, `resumption-2026-10-08`.

**You receive** one response that combines the output of every request in the turn. When you stream, output from before a pause isn't delivered again.

**You pay for** each underlying request, since the API bills them all.

**You still check** the last response, which can be unfinished when the turn hits your limit or gets no token.

**You accept** beta terms: the feature comes under your agreement with Anthropic, for example the Commercial Terms of Service, and the Beta Services section of the Service Specific Terms.